Two of Tomás's research agents keep handing the same question back and forth, and two others disagree with no way to settle it. He develops tools for an agricultural cooperative, and his first instinct is to write a stricter rulebook.

Anthropic's "Building Effective AI Agents" guide points in a different direction for collaborative systems, where agents coordinate peer to peer. It says that success requires frameworks for collaboration rather than strict instructions, and that these frameworks define three things: division of labor, problem-solving approaches and effort budgets. The guide also lists both of Tomás's problems as additional challenges of the design: preventing agents from bouncing tasks indefinitely and implementing robust conflict resolution mechanisms. Following it, he would set out who covers what, how problems are approached and how much effort is budgeted, then add a mechanism for resolving disagreements.